David Boyle is the founder of Audience Strategies, the company that produces the annual "State of Electronic Music" report with the Night Time Industries Association. Explaining his view of Claude in Anthropic's case study, Boyle said it "feels smarter in ways that matter to our work—researching, thinking, making decisions, and understanding the world." He also remarked that he rarely needs to explain anything to it and that it "just works."